The `build-zoom-video-sdk-app` skill belongs to the Zoom plugin for Claude, found at `partner-built/zoom-plugin` in the anthropics/knowledge-work-plugins GitHub repository. It is a reference for Zoom Video SDK, the kit for building fully custom video sessions rather than actual Zoom meetings. Its platform guides cover nine targets: Web, React Native, Flutter, Android, iOS, macOS, Unity, Linux and Windows. Each has its own file, such as `web/SKILL.md`, `ios/SKILL.md` or `unity/SKILL.md`.